**Why one teammate sees a different waiting step**

Aiko and Ben compare transcripts of the same task in Claude Code. While their database server is still starting, Ben's session shows a call to `WaitForMcpServers`, and Aiko's never does. Ben suspects a broken install.

The difference comes from tool search, the default Claude Code configuration in which Claude searches for tools from Model Context Protocol (MCP) servers and waits for a connecting server inside the `ToolSearch` call. Without tool search, Claude waits with the `WaitForMcpServers` tool instead. Configurations without tool search include:

- `ENABLE_TOOL_SEARCH=false`
- a model earlier than Claude Opus 4.5, Claude Sonnet 4.5, and Claude Haiku 4.5 on Google Cloud's Agent Platform

Ben can check whether he set that variable or runs one of those earlier models on Agent Platform. Either one explains what he sees.